With no usable logs or tickets for a Claude-powered app, test cases can be generated, but not from the system prompt alone. The developer first writes down three to five real examples and explains in a sentence what makes a case hard in that domain. Variations are then built from those examples, informed by the system prompt, tool descriptions, docs and tests. `/claude-api build-eval` lists this approach last, as synthesis from the codebase, and labels it the lowest-fidelity source.